**I split my failed plugin request into batches of five, but my Claude Tag Bundle ended up with only the last five. What did I miss?**

Each plugins request to the Claude Tag API (beta, Claude Enterprise only) replaces the Bundle's list, so every batch overwrote the one before. When you split a large addition after a `503`, each request must hold the current list plus a few more plugins.

Before the first batch, read the list again. A `503` on plugins means Anthropic couldn't read the list or complete a check, and the API might have stored the change anyway. Retry only if you still need it, use exponential backoff, and limit the number of attempts, since some causes last.